Late on a Friday, an engineer at a logistics firm ships a new version of the company's parcel-tracking MCP server, and a colleague reports that it is misbehaving. He needs to know whether the trouble arose while the release was being built or after it started running, and he may want to halt it.

His team hosts the server in Manufact and uses the Manufact plugin from the Claude marketplace, which deploys, monitors and manages MCP servers and MCP Apps. Six of its tools concern deployments:

- `deploy`
- `get_deployment`
- `list_deployments`
- `stop_deployment`
- `get_deployment_build_logs`
- `get_deployment_runtime_logs`

Build logs and runtime logs have separate tools, which matches his question. Going by the names, `list_deployments` and `get_deployment` locate the release, the two log tools cover the two stages, `stop_deployment` halts it, and `deploy` ships the fix.